**My pandas job crawls when it groups and joins some parquet files, and honestly I'd rather not learn a different API. Does the ClickHouse Best Practices plugin for Claude have anything for that?**

It does: the skill to look at is `chdb-datastore`. Its description targets users who have tabular data and want to filter, group, aggregate or join it, or who want to speed up slow pandas. The data forms it names are a pandas DataFrame, parquet, csv, Arrow and json, so your parquet files are covered. The skill provides chDB DataStore, which the listing describes as having the "same pandas API". Since the API matches pandas, that addresses your wish to avoid learning a new one.